**Variants of on-demand compaction in the Messages API**

On-demand compaction replaces earlier messages with a summary that Claude writes at the application's request, and it includes several variants. Background compaction runs the compaction request while the conversation continues on its full history, then swaps in the summary when it arrives. Keep-tail compaction summarizes the older turns and keeps the last few turns word for word after the summary. The tool runner compaction helper is a method on the SDK tool runner that sends the compaction request once the current turn and its tool calls finish.